**Which role lets a teammate apply agent changes?**

A teammate with the billing or user role can read agents, deployments, vaults, vault credentials and environments by running the Anthropic Terraform provider with their login on the Claude API. Creating, modifying or destroying any of those Claude Managed Agents resources is refused by the API, because a login has no more authority than its owner's role. The minimum is a developer role, held at the organization level or in the workspace the login acts in. Workspace Limited Developer satisfies the workspace option.